# The boundaries of the policy-monitor skill

Policy drift is the gap that opens when a team's data practices move forward and its privacy policy stays behind. The `policy-monitor` skill, part of the privacy-legal plugin in Anthropic's claude-for-legal repository, looks for that gap within limits that it states for itself.

The first limit concerns the kind of change being watched. The skill monitors drift in internal practice, such as a privacy impact assessment approving a new data category. External legal change is outside its scope, and catching regulatory changes falls to a separate skill, `reg-gap-analysis`.

A second limit concerns evidence. Only structured outputs saved to the configured folder are read. Informal decisions made over email or Slack are not examined.

The third concerns authority over the policy text. The skill drafts suggested language and flags decisions, but it does not update the policy. A human reviews and approves every change.

The way each run closes follows the same division of labor. Claude is told to finish with the next-steps decision tree defined in the `## Outputs` section of the plugin's CLAUDE.md configuration file. That tree has five default branches: draft the X, escalate, get more facts, watch and wait, and something else. These are described as "a starting point, not a lock-in," and Claude is to customize the options to whatever the skill has just produced. The skill states the handoff in one sentence: "The tree is the output; the lawyer picks."